Tool runner support for `pause_turn` is version-dependent in the Claude API's Python and TypeScript SDKs. The runner (beta) manages the tool-use loop, and `pause_turn` is the stop reason returned when the server-side tool loop hits its iteration limit. From `anthropic` 1.1.0 in Python and `@anthropic-ai/sdk` 0.121.0 in TypeScript, the runner resumes the turn by itself. Any earlier release ends the run and hands back the paused turn as the final message, raising no error, so use a manual loop to handle `pause_turn` there.